Calling the Zoom API for one particular customer of a multi-tenant Marketplace app means using that customer's token. The partner-built Zoom plugin's Marketplace Publishing & ISV Guide ties a client object to an account ID at construction:

```javascript
const client = new ZoomAPIClient('customer_account_id');
```

From then on, every request fetches a valid token for the stored account, builds its URL by appending the endpoint path to `https://api.zoom.us/v2`, and sends two headers: `Authorization` with the value `Bearer` followed by the token, and `Content-Type: application/json`. The class that wraps this per-customer behavior is `ZoomAPIClient`.